Splitting the configuration seemed tidy to Jonas, a DevOps lead. He put the monitoring server's token in his organization's server-managed settings and left the server's address in the variables of each Anthropic-hosted cloud environment. His Claude Code cloud sessions then stopped using that address.

When a credential is set in server-managed settings, Claude Code removes endpoint variables that were set outside managed settings. If the OpenTelemetry collector requires a credential, the whole export belongs in the server-managed `env` block:

```json
{
  "env": {
    "CLAUDE_CODE_ENABLE_TELEMETRY": "1",
    "OTEL_METRICS_EXPORTER": "otlp",
    "OTEL_EXPORTER_OTLP_PROTOCOL": "http/json",
    "OTEL_EXPORTER_OTLP_ENDPOINT": "https://collector.example.com",
    "OTEL_EXPORTER_OTLP_HEADERS": "Authorization=Bearer your-token"
  }
}
```

Moving the token into the environment's variables is no alternative, because anyone who uses the environment can read them. Server-managed settings don't configure Claude Tag or Cowork sessions.